Anthropic's statement at anthropic.com/news/redeploying-fable-5 accompanied a Claude Platform change dated July 1, 2026, when access to a pair of models was restored. One of the pair had been launched for all customers and the other for participants in Project Glasswing. They were Claude Fable 5, with the ID `claude-fable-5`, and Claude Mythos 5, with the ID `claude-mythos-5`.